# Decision Guide: Asking and Reading Teacher Replies in k12-lesson-plan-creation

This guide covers the choice points that Anthropic's `k12-lesson-plan-creation` skill (anthropics/k12-teacher-skills) sets for Claude while it talks with a K-12 teacher.

**Does anything need clarifying?**
- Yes: send the clarifying questions and the draft offer together as one structured-question round. The offer is separate and is not counted in the limit of 2 questions.
- No: ask the draft offer by itself.

**Is a structured question tool available?**
- Yes: pose the offer through it.
- No: pose it in chat.

In both cases the question reads, "Should I build a full classroom-ready packet (lesson plan + student materials, as editable, printable documents), or do you want to see a quick draft first?" and the options are "Go ahead and build it" and "Quick draft first". The full wording belongs in the question, since a teacher may answer without reading the surrounding chat.

**Do the answers say what the lesson teaches?**
- Yes: there is no second round.
- No: this is the only condition under which a second round happens.

**What did the teacher say about the draft?**
- The reply selects the draft option or asks to see the draft: present the draft.
- Anything else: the full packet is the default, so run Steps 2–3 (grounding in standards and building the lesson) and go straight to Step 5 (Output).

**Has a draft just been shown?**
- Ask what's next in plain chat, not with pickable options, because a typed reply can contain the changes and a picked option cannot.
- If changes are requested, apply them to the draft in chat and re-present it. Edits are quick at that stage.